**What are the limits that make Claude shrink an image?**

*Writing a preprocessing step. Need the numbers, and does it ever stretch or squash?*

The aspect ratio is preserved. Claude picks the largest proportional size that passes two checks at once, and the values depend on the model's resolution tier:

- **Edge limit:** neither side may exceed 1,568 px on the standard tier or 2,576 px on the high-resolution tier.
- **Visual token limit:** the cost, `⌈width / 28⌉ × ⌈height / 28⌉`, may not exceed 1,568 tokens on the standard tier or 4,784 on the high-resolution tier.

Passing one check isn't enough. Note that 1,568 appears twice on the standard tier, once as pixels and once as tokens, and these are separate limits. Confirm your model's tier before hard-coding either pair.